The billing address on a Claude Team plan determines the plan's tax jurisdiction, meaning the jurisdiction whose taxes apply. Anthropic's Help Center article "Understanding your billing address and tax calculation" explains how to view or update that address. Like other billing detail updates, a change to it applies only to future billing cycles.